**Design note: what an agent needed to know about a calculator tool**

*Context.* The Claude Cookbook "Tool evaluation" notebook (September 10, 2025) has an agent solve tasks with a tool and then critique the tool's name, parameters, description and errors. Its Python agent loop uses `claude-sonnet-4-6`. This note collects what the sample report said about the design of the notebook's `calculator` tool.

*Name.* The agent consistently called "calculator" clear and descriptive.

*Parameter.* The input `expression` drew repeated criticism, because nothing documented which syntax, operations or functions it accepted.

*Description.* In the standard deviation task, the agent wrote that the tool lacked a description of its capabilities and limitations. Advance notice that functions like `sum()`, `std()`, `round()` and `int()` were unsupported would have helped it.

*Syntax.* The caret `^` did not work for exponentiation, and the agent had to switch to `**`. An expression such as this one was accepted:

```python
(57.95918367346939)**0.5
```

To cut down on trial and error, the agent recommended documenting the supported operators (`**`, `/`, `*`, `+`, `-`) and placing syntax examples in the tool description.

*Capabilities.* Beyond documentation, the feedback proposed new behavior:

- common math and statistics functions: `round()`, `sum()`, `mean()`, `std()`, `log`, `exp`, `sqrt`, `math.floor()` and `math.ceil()`
- a parameter for specifying decimal precision in the result
- variable assignment and multi-line operations
- specialized calculations such as standard deviation or pH

These items were the agent's suggestions, and the calculator evaluated in the report did not have them.